At a game studio whose infrastructure lives in Google Cloud, a site reliability engineer wants to put a nightly agent job on hold. He is unsure where his project and workspace identifiers belong in the request.

For Google Cloud (Anthropic managed), both go in the URL path. The call is Pause Deployment from the Claude Managed Agents beta, which pauses a deployment, a configured instance of an agent:

```bash
curl https://claude.googleapis.com/v1/projects/$ANTHROPIC_GOOGLE_CLOUD_PROJECT/locations/global/workspaces/$ANTHROPIC_GOOGLE_CLOUD_WORKSPACE_ID/invoke/v1/deployments/$DEPLOYMENT_ID/pause \
    -X POST \
    -H 'Content-Length: 0' \
    -H 'anthropic-version: 2026-10-21' \
    -H 'anthropic-beta: managed-agents-2026-04-01' \
    -H "Authorization: Bearer $(gcloud auth application-default print-access-token)"
```

The path names the project, the `global` location and the workspace, then continues with `invoke` and the usual `/v1/deployments/$DEPLOYMENT_ID/pause`. The bearer token comes from `gcloud auth application-default print-access-token`, and the empty POST is marked with `Content-Length: 0`.